Two symptoms can show up in a Messages API application that gives Claude tools: a tool call appears as ordinary text in the reply, or a call the task required never happens. Both are known effects of running with thinking turned off, meaning Claude does no reasoning first. When they appear, check whether `thinking.type` is `"disabled"`, which Claude Haiku 5.5 and Claude Opus 5 take, or `"between_tools"`, which Claude Sonnet 5.5 takes. Those three models accept the setting only at `high` effort or below.